# Lab exercise: shut down two environments that share one server

**Setup.** A Kubernetes cluster runs self-hosted Claude Managed Agents 0.17.0 and is moving to 0.20.0. Sandboxes live in two namespaces, `cma` and an example second one called `cma-batch`. No workers run outside the sandbox chart, and no tool such as Argo CD is syncing the deployment. Write the commands that stop the old release.

**Step 1: capture the server's name.** The label `anthropic.com/role=server` identifies the Deployment:

```bash
server=$(kubectl -n cma-server get deployment -l anthropic.com/role=server -o jsonpath='{.items[*].metadata.name}')
echo "$server"
```

If a blank line appears, confirm which cluster `kubectl` points to before going further.

**Step 2: drain the sessions.** Stop clients from sending messages. Open a second terminal that points to your server and repeat this command until no session is running:

```bash
ant beta:sessions list --status running
```

When a session doesn't finish, interrupt its agent. Docker Compose deployments drain the same way.

**Step 3: stop each environment.** The dispatcher manages sandboxes, and it is scaled to zero before the sandbox pods are deleted. Only the namespace differs between environments, so a loop in the first terminal works:

```bash
for ns in cma cma-batch; do
  kubectl -n "$ns" scale deployment cma-dispatcher --replicas=0
  kubectl -n "$ns" wait --for=delete pod -l anthropic.com/role=dispatcher \
    --field-selector=status.phase=Running --timeout=2m
  kubectl -n "$ns" delete pod -l anthropic.com/role=sandbox
done
```

**Step 4: stop the servers.**

```bash
kubectl -n cma-server scale deployment/$server --replicas=0
kubectl -n cma-server wait --for=delete pod -l anthropic.com/role=server --timeout=90s
```

**Check your answer.** The dispatcher wait uses a `2m` timeout and the server wait uses `90s`. Step 4 runs once, after both namespaces have finished step 3.